Grounding responses in quotes is a technique for long document tasks with current Claude models, including Claude 4.6 and later models and Claude Haiku 4.5. The prompt asks Claude to quote the relevant parts of the documents before it carries out the task, which helps it focus on relevant content and ignore the rest. A prompt for a physician's assistant can place this instruction after the patient documents:

```text
Find quotes from the patient records and appointment history that are relevant to diagnosing the patient's reported symptoms. Place these in <quotes> tags. Then, based on these quotes, list all information that would help the doctor diagnose the patient's symptoms. Place your diagnostic information in <info> tags.
```